**A work item fails after an attempt to lock memory files**

The worker for a Claude Managed Agents self-hosted environment fails a work item whenever something already exists at a memory store's path under `/mnt/memory/`. One way to trigger this is trying to enforce read-only memory at the filesystem level by mounting a read-only volume there, since the mount itself creates a directory at the path. Avoid that mount. In this beta feature, the local copy of an `access: "read_only"` store is protected by disabling `bash` and withholding custom tools and MCP servers that write to the sandbox.